**Old habit: I preserve the method on redirects and don't think much about framing. Anything to change on the allow step of our connector's sign-up with Claude?**

Yes, on both counts. The permission screen is where a person grants an OAuth client access to their account, and it needs these protections. Build the allow button as a `POST` form covered by your cross-site request forgery (CSRF) protection, using a token tied to the session. Prevent other sites from showing the screen in a frame. After the form, redirect with status 302 or 303, never 307, because a 307 passes the form's contents on to the client. Signing in with Claude is a Beta Service and might not be suitable for production use.